**Q: CodeRabbit bought more Snowflake capacity through Claude Marketplace, correct?**

Not quite, since the vendors are swapped. CodeRabbit expanded its Vercel plan through Claude Marketplace. The companies that expanded their Snowflake capacity were Power Digital and ThoughtSpot, and they did so using their existing Anthropic commitment. All three cases were reported in an article dated Sep 23, 2026 on Anthropic's Claude enterprise announcements page, titled "How CodeRabbit, Power Digital, and ThoughtSpot scale with Snowflake and Vercel on Claude Marketplace".